**Side by side: the advisor on the Messages API and in Claude Managed Agents**

Claude Platform offers an advisor, meaning a second model that the working model consults, on two surfaces. They differ in where the advisor is declared, what can be tuned, and where the advice arrives.

| Question | Advisor tool (beta), Messages API | Claude Managed Agents session |
|---|---|---|
| Where is it declared? | As a tool definition in `tools` | As the `advisor` member of the agent's `multiagent` block |
| Are `max_uses`, `max_tokens` and `caching` options offered? | Yes, as tool options | No |
| Where does the advice arrive? | In `advisor_tool_result` blocks in the response | In thread events on the session's event stream |

On the Messages API, requests go through the beta interface. Python code calls `client.beta.messages.create(...)` with `betas=["advisor-tool-2026-03-01"]`, and the equivalent header is `anthropic-beta: advisor-tool-2026-03-01`. The extra options come with a constraint. Editing the advisor tool partway through a conversation invalidates the thinking blocks already in the history and can return a 400. For that reason `caching` gets its value once, and a different advisor, or none, is introduced only when a new conversation begins.

In Managed Agents the `advisor` member has this shape, with the advisor's model as the value of `model`:

```
{"type": "enabled", "model": ...}
```

A team that supports both surfaces needs two readers for the advice. Code that scans a response for `advisor_tool_result` blocks finds none in a Managed Agents session, where the place to look is the session's event stream.